**Q: Where does Claude start when it writes `differentiation.json` for the k12-lesson-differentiation skill, and what has to be in there?**

Claude writes the `shared` block first, the registry of content that several documents draw on. Anthropic's k12-lesson-differentiation skill requires four identity fields in it: `subject`, `grade`, `standard_code` and `standard_text`, the last holding the standard verbatim. A `duration` field is optional. Each tier task gets its own key (`t1`, `t2`, …), and the exit ticket is registered as `exit_ticket`. Vocabulary, sentence supports and misconceptions go in as composed blocks, for instance a vocabulary `table` or a misconceptions `table`.